Deep into a long refactoring session, Leila, a mobile developer, sees Claude Code display a critical alert about memory. She wonders what set it off and whether it will stay on screen for the rest of the session.

This is Claude Code's critical memory usage warning, and it is tied to one threshold. It appears when the session's heap memory passes 2.5GB. It isn't permanent: as soon as memory use falls back under 2.5GB, the warning goes away.

Leila therefore clears it by freeing memory. She can restart Claude Code and resume the same conversation in a fresh process:

```bash
claude --continue
```

If she isn't using fullscreen rendering, running `/compact` in the session frees memory as well. With either route, the warning disappears once usage is below the 2.5GB mark.